Long web addresses pasted as plain text fill the footnotes of a stock report, and the publishing assistant preparing it wonders where each reference should point. The quality checklist in the initiating-coverage skill, in the equity-research plugin of Anthropic's anthropics/financial-services repository, makes clickable hyperlinks mandatory in an initiation report, with no raw URLs displayed anywhere. SEC filings link to the EDGAR viewer. Earnings transcripts link to Seeking Alpha or company IR (investor relations). Press releases link to the company IR page, presentations link to PDF URLs, and industry reports are linked if publicly available. Subscription data such as Bloomberg or FactSet is noted as "(subscription required)". Before delivery, 3-5 sample hyperlinks are tested with Ctrl+Click to make sure they work.